**Q: Data engineer here. A scientist on our team converts instrument files by chatting with Claude and the Instrument Data to Allotrope skill. That's fine for one-offs, but I need this in a production pipeline. Do I have to reverse-engineer what it did?**

No. Besides producing the converted data, Claude's Instrument Data to Allotrope skill generates Python parser code that you can export. That code exists for people in your role: it lets data engineers reliably replicate the conversion in production pipelines. So your scientist can work out the conversion of a raw instrument file to Allotrope Simple Model (ASM) JSON or flattened 2D CSV with the skill, and then pass you the exported Python parser for the pipeline.